Async tools on the Claude Messages API aren't supported by models older than Claude Opus 4.8. On such a model, any one of three things makes a request return a 400 error. The first is the wait tool (`wait_20261101`) in `tools`. The second is a running result, which is a `tool_result` block with `status: "running"`. The third is a late result, meaning a result for a call sent after the one in the `user` message right after that call.